**Appending instead of rewriting: how Claude API agents change course under prompt caching**

Prompt caching on the Claude API depends on a prefix match: a request benefits when it starts with the same content as an earlier one. An agent, however, often has to change during a session. Three such changes invalidate the cache when made directly: editing the system prompt, adding or removing tools, and switching models. For the first two, the remedy is to add new material while leaving the existing prefix untouched.

Consider instructions first. When the operator needs to redirect the agent, the harness appends a `{"role": "system", ...}` message to `messages[]`. This needs no beta header, but it is limited to supporting models. Such a model gives the message operator authority and does not treat it as user text. For a model without support, the harness places a `<system-reminder>` text block in the user turn.

Tools follow the same logic. Tool search lets Claude look through a large tool set and load just the schemas that the request needs. Those definitions are appended, never swapped for others, so the prefix survives. The agent also avoids carrying every schema from the first turn.

A model change cannot be expressed as an append. Its workaround is structural: spawn a subagent on the other model for the sub-task, and leave the main loop where it is.

A stable prefix still needs cache breakpoints, the markers for where cached content ends. A multi-turn agent pairs two mechanisms. One explicit breakpoint goes on the static system prefix, and top-level automatic caching covers the conversation tail on platforms where automatic caching is available.